Ibrahim administers Claude for Government for a labor department and wants new hires to end up in the right bureau when they first sign in. Sign-in routing rules do this by placing people in an organization.

As a tenant administrator, he opens **Identity and access** in the web portal's tenant view and goes to **Sign-in routing**. He picks who the rule covers and which organization those people go to, then selects **Add rule**.

Order matters once he has several rules. They are evaluated from the top down, and a person is placed by the first rule that matches. If two rules both cover an inspector, the higher one decides the organization. Should Ibrahim want to route by group, he needs directory sync, which brings in users and groups from the identity provider.